An escape-room company is comparing clouds for a puzzle-design agent whose later steps build on reasoning from earlier ones. The developer asks whether that continuity survives on every provider.

A self-hosted Claude Managed Agents server can send a model's earlier thinking back with each call so that the model keeps its reasoning. The setting is `inference.thinking_binding` (`CMA_INFERENCE__THINKING_BINDING`). When on, the server sends the `thinking.block_binding` field and the `thinking-binding-controls-2026-08-01` beta.

It is available only with `anthropic`, `bedrock`, or `gateway` with `format: anthropic-messages`. That leaves out `vertex`, `foundry`, and the other gateway formats. The default is `true`, except on `gateway`, where it is `false`.

Where the setting is off or unavailable, models that omit thinking text by default lose their earlier reasoning, and no error reports it. The company should weigh that in its choice of provider.